Checkout has slowed down at an online shop, and the engineer on call needs to find out why. The clues are spread across several kinds of monitoring data in Datadog. He would like to ask about them in ordinary sentences while he has the code open in Claude Code.

With the Datadog plugin for Claude Code, he can do that. The plugin lets users query Datadog logs, metrics, traces, dashboards and more through natural conversation. He could type a plain question about recent checkout logs, then ask about the related metrics or traces.

This works because the plugin connects Claude Code to Datadog through a preconfigured Datadog MCP server, so Datadog is usable directly inside Claude Code. The plugin appears in the Claude plugin marketplace on claude.com, and it is in preview.